During live matches, a cricket-scores app labels each incoming commentary line by event type and writes a short recap after every over. Both steps run on Claude Opus 5.6, and fans see the results lag behind play.

Two models in the current Claude lineup are rated for lower latency. Claude Haiku 5.5 is rated Fastest and is meant for high-volume, latency-sensitive classification, extraction and routing, which matches the labeling step. Claude Sonnet 5.6 is rated Fast and offers the best combination of speed and intelligence, which makes it a candidate for the recaps. Claude Opus 5.6 and Claude Fable 5.2 are both rated Moderate.

These ratings only compare the current models with each other. Actual latency depends on prompt length, output length and thinking effort, so the developer should look at those three factors while testing `claude-haiku-5-5` and `claude-sonnet-5-6`.